Staleness checking is one of the reasons to give a Claude API agent its own `edit` tool instead of leaving file changes to bash. The check compares the file's current state with what Claude last read, and the tool can reject the write if the file has changed in the meantime. That rule is an invariant, a condition meant to hold for every write, and bash cannot enforce it.